# A conversation at the start of a restore: no server is running

Two engineers are about to restore the database of their self-hosted Claude Managed Agents deployment on Kubernetes after a failed upgrade.

**Ines:** Nothing is serving requests. Can we restore first and sort out the pauses afterwards?

**Tom:** The restore drops any pause, forced stop, archive or delete newer than the backup. We want the list of paused agents from the current database. After restoring, we start only the servers, pause those agents again as administrators, and keep sandboxes down until that's done.

**Ines:** How do we get a list without a server?

**Tom:** We start the new release's servers and nothing else. Then an administrator reads this, every page of it:

```
GET /v1/agents?include_archived=true
```

We write down each agent whose `status.type` is `pausing` or `paused`. Because we're on Kubernetes, we read it a second time right before we stop the servers for the restore.

**Ines:** Suppose those servers won't start.

**Tom:** That's the only case where we wait and read the list after the restore. It's a weaker list then, since pauses newer than the backup are missing from it.

**Ines:** So it can't tell us which agents to pause.

**Tom:** Not completely. We still note the ones it shows as `pausing` or `paused`, and then we pause all agents, archived ones included.

**Ines:** And how do the others get back to work?

**Tom:** One at a time, later. An agent that isn't in our notes gets unpaused only if we're sure it wasn't paused before the restore.